**Decision guide: which June 2026 Claude Desktop release does a third-party deployment need?**

An administrator of a third-party (3P) deployment of Claude Desktop can set a minimum version by matching requirements to the release that first met them.

**You use Bedrock with single sign-on (SSO): v1.11187.4 (2026-06-05).** This release fixed three faults. SSO sign-in had failed behind corporate proxies that intercept secure traffic, expired SSO tokens had triggered a fresh sign-in every hour where an automatic refresh was expected, and resumed sessions had failed on their first message.

**You want Fable or Mythos models: v1.11847.5 (2026-06-09).** Support for the Fable model family arrived here. Mythos support came with it, on the condition that your organization has access to Mythos.

**You want Claude to work with Microsoft 365 content: v1.12603.1 (2026-06-11).** It introduced the built-in Microsoft 365 connector. Setup was split between two roles: the administrator configured the connector from the Setup window's server presets, and users signed in through their browser. Claude could then search and read mail, calendar, OneDrive and SharePoint.

**You also need Teams channel messages or meeting transcripts: v1.12603.1, plus one more setting.** These were examples of additional read scopes, which an administrator granted with the scope setting on the managed server entry.

**You are asking what access the connector requests.** As released in v1.12603.1 it asked for read-only access by default, and the extra scopes described in that release were read scopes as well.

A deployment that needs all of these should treat v1.12603.1 as its minimum, since it is the latest of the three releases.